**Q: Steps to manually update Claude on iOS?**

There are four steps, all in the App Store:

1. Open the App Store.
2. At the top of the screen, tap the "My Account" button or your photo.
3. Scroll down until you see the pending updates.
4. Next to Claude for iOS, tap "Update."

That brings Claude for iOS to the newest version, which is worth doing if you aren't seeing the latest features. If you have Claude for Intune (the managed version of Claude for iOS for Enterprise plans) and your organization installed it through Intune, update timing is in your IT team's hands.